**`inferenceVertexBaseUrl` is origin-pinned**

`inferenceVertexBaseUrl`, the Private Service Connect endpoint key for Claude Desktop on 3P with Google Cloud's Agent Platform (formerly Vertex AI), carries the "origin-pinned" label. If a bootstrap server delivers the URL, the URL must share the origin of `bootstrapUrl`; otherwise Claude Desktop drops it. Setting `bootstrapOidc` lifts this limit. The rule never applies to a value set in an MDM profile, in the local configuration file or in the Enterprise Admin Console.